`enableWeakerNestedSandbox` is a `bool` key in `SandboxSettings`, the Python Agent SDK type that configures command sandboxing. Setting it to `True` enables a weaker nested sandbox for compatibility. The default is `False`. Like the other sandbox keys, it goes in the dict passed to the `sandbox` option of `ClaudeAgentOptions`.

```python
from claude_agent_sdk import ClaudeAgentOptions

options = ClaudeAgentOptions(
    sandbox={"enabled": True, "enableWeakerNestedSandbox": True}
)
```